The august connector for Claude, which runs research with digital twins of a company's users, lists five tools that concern focus groups. They are `create_focus_group`, `add_focus_group_stimuli`, `end_focus_group`, `get_focus_group_results` and `list_focus_groups`. Running full focus groups directly in Claude is one of the uses that august names for the connector, alongside one-on-one interviews and surveys.